A background or cloud session in Claude Code that fails for lack of a credential, although credentials are already configured, may be running an old version. Two earlier behaviors produce this symptom: background sessions handed to an idle pre-initialized worker could fail before v2.1.174, and cloud sessions left idle before they were claimed could fail before v2.1.176. Both report `Could not resolve authentication method`. Moving to Claude Code v2.1.176 or a later release is the recovery for either one.